Inheriting a 3D-printing bureau's slicing agent, a contractor finds two unlabeled strings in the deployment settings and a third variable with no stored value at all. The agent uses a Claude Managed Agents self-hosted sandbox, meaning that its tools run on the bureau's own servers, and each credential has a recognizable form.

| What the contractor sees | Credential | Purpose |
|---|---|---|
| `sk-ant-oat01-...` | `ANTHROPIC_ENVIRONMENT_KEY` | Access to one environment's work queue |
| `whsec_...` | `ANTHROPIC_WEBHOOK_SIGNING_KEY` | Verifying webhook signatures, when webhooks wake the worker |
| A different value for each session | `ANTHROPIC_WORK_SECRET` | Posting that session's events and using its attached memory stores |

The empty variable is expected. The work-item `secret` is issued by Anthropic on the work item that a worker claims, so nobody stores it ahead of time. It should reach only the sandbox serving that session and never appear in images, shared volumes or logs.